**Replies from `inspection-to-capa` are long. Can Claude just save the documents to a file instead?**

Not as a replacement for the reply. The skill, in the Claude for Manufacturing plugin, tells Claude to print every document it produces in the reply, in full, because a document that exists only on disk has been neither seen nor checked. Saving an additional copy is fine as Word or Excel, never as `.txt`.

Two related rules apply. A record handed to another skill is saved and summarised, never pasted as raw YAML. The name on an approval is asked for, never taken from the account.